To track revisions of his agent's notes, Pavel copies them into a spreadsheet every Friday. He is a solo developer working in Go, and he would like to read revisions from the API instead.

The Anthropic Go SDK exposes memory versions through the beta service `client.Beta.MemoryStores.MemoryVersions`, which has `Get`, `List` and `Redact`. `List` takes a memory store's ID, calls GET `/v1/memory_stores/{memory_store_id}/memory_versions`, and returns `*pagination.PageCursor[anthropic.BetaManagedAgentsMemoryVersion]`. `Get` takes a version's ID and calls GET `/v1/memory_stores/{memory_store_id}/memory_versions/{memory_version_id}`.

```go
// listParams is an anthropic.BetaMemoryStoreMemoryVersionListParams
page, err := client.Beta.MemoryStores.MemoryVersions.List(ctx, memoryStoreID, listParams)

// getParams is an anthropic.BetaMemoryStoreMemoryVersionGetParams
version, err := client.Beta.MemoryStores.MemoryVersions.Get(ctx, memoryVersionID, getParams)
```

The `version` value is an `*anthropic.BetaManagedAgentsMemoryVersion`. Pavel should note that the positional argument of `List` is the store's ID, not the ID of a single memory.